**`anthropic_beta_claude_tag_slack_workspace`** is a data source in the Anthropic Terraform provider, which is public beta software. It represents one Slack workspace that the organization has connected, whether the connection was made by the workspace itself or through its Slack Enterprise Grid. By default it returns the settings the workspace stores. With `include_inherited`, it returns the settings that apply in the workspace instead.

```hcl
data "anthropic_beta_claude_tag_slack_workspace" "main" {
  id = var.workspace_id
}
```